Sign-offs in the `/claude-api build-eval` workflow (part of the `claude-api` skill) are the two approvals that are always required while an eval for a Claude app is built: one for the inputs and one for the grading method. Each is a literal pause in which the proposal is stated and approval is requested. Only a clear yes from the user counts. Silence does not, and neither does Claude's own judgment that the proposal is fine. After several rounds of refinement, the final version is restated in one message and confirmed once more.